Working on the Anthropic SDK for Python calls for an environment that has the expected Python version. Two setup paths provide one automatically. The first is a single script in the anthropic-sdk-python repository, and the second is a sync command that follows a manual installation of the dependency manager.

```sh
# path one
$ ./scripts/bootstrap

# path two, after installing uv manually
$ uv sync --all-extras
```

That dependency manager is `uv`, which the project says it uses because it provisions such an environment automatically.